Attaching a document to a deployment's opening user message lets the configuration say where the data comes from, what the document is called and what else the model should know about it. Those three things map to `source`, `title` and `context`, and the Anthropic Terraform provider marks each as optional. They belong to `initial_events.user_message.content.document` on `anthropic_beta_deployment`.

```terraform
content = [
  {
    document = {
      source  = { text = { data = "Order 1: two chairs" } }
      title   = "Orders"
      context = "One order per line."
    }
  },
]
```